A community theater's volunteer developer has agent files for box-office questions and a GitHub Actions workflow ready to switch on. No `claude-lock.json` exists in the repository yet, and he expects the workflow to add one.

It won't. `claude-lock.json` is the lockfile where `ant apply` (CLI 1.30.0 or later) records the ID of each Claude API resource it creates. The last step of Anthropic's example workflow runs `git commit -am`, and it commits changes only to a lockfile that Git is already tracking.

He should work in this order. First, run `ant apply` on his own machine from the repository root and approve the plan. Second, commit the `claude-lock.json` it writes. Third, enable the workflow. A lockfile that never reaches the default branch causes the next run to create the new resources again.